**`BetaManagedAgentsMCPToolConfig`**

`BetaManagedAgentsMCPToolConfig` is the resolved configuration for one specific MCP tool in the beta Claude Managed Agents API. It has three fields. `enabled` is a boolean, `name` is a string, and `permission_policy` is the permission policy for tool execution, expressed as one of three policy types.

```
BetaManagedAgentsMCPToolConfig object
  enabled: boolean
  name: string
  permission_policy: BetaManagedAgentsAlwaysAllowPolicy
    or BetaManagedAgentsAlwaysAskPolicy
    or BetaManagedAgentsAutoPolicy
```